With nothing overridden, the Long-Horizon Coding Agent Demo (Anthropic's archived AWS re:Invent 2025 project) builds the Canopy app on the Bedrock model `us.anthropic.claude-opus-4-6-v1`, in region `us-east-1`, using the AWS CLI profile called `default`. The variables behind those values are `PROJECT_NAME` (`canopy`), `DEFAULT_MODEL`, `AWS_REGION` and `AWS_PROFILE`. The GitHub repository the agent targets is supplied by you in owner/repo form, as `GITHUB_REPO` inside `Makefile.local`.